`allowed_hosts`, `allow_package_managers`, and `allow_mcp_servers` are the three networking settings of a Claude Managed Agents (beta) cloud environment whose networking type is `limited`. The first opens the hosts you list to code in the sandbox for any request, with Go's module services as the exception. The second and third settings add no hosts for web search and web fetch.